Every operation tagged `fusion_default` and ranked at rung 4, the bottom of the hours ladder, is what results when a plant supplies no cutting data: the CAM path is left running on library feeds, and the feature path, the other way of deriving hours from geometry, cannot compute a cut time. A plant avoids this with a line `Fusion tool library: <name>` or with a `Cutting data` table (Material, Tool class, SFM, Chip load ipt, Basis). The table belongs under `### Machining data` in the Plant context, where the Claude for Manufacturing `quote-build` skill from Anthropic reads it.